A backend engineer at a transit nonprofit needs starting numbers for throttling a public, no-login MCP server. She knows that claude.ai users arrive as one crowd and desktop users arrive one by one, and a single limit would suit neither group.

The abuse-protection reference in the `build-mcp-app` skill of Anthropic's `mcp-server-dev` plugin gives a tiered token-bucket limiter in TypeScript, where each bucket has a capacity and a refill rate per second:

```ts
const ANTHROPIC_CIDRS = ["160.79.104.0/21", "153.61.216.0/21", "2607:6bc0::/48"];
const TIERS = {
  anthropic: { capacity: 600, refillPerSec: 100 }, // shared pool
  other:     { capacity: 30,  refillPerSec: 2   }, // per-IP
};
```

The `anthropic` tier is a single shared pool for all traffic from Anthropic's ranges, with capacity 600 and a refill of 100 per second. The `other` tier applies per IP, with capacity 30 and a refill of 2 per second. The reference describes this limiter as a per-replica backstop.